**Q: Found an MCP server that looks malicious. Where do I report it?**

Report it to Anthropic's vulnerability disclosure program. When the report asks for the Asset, choose:

```
https://github.com/modelcontextprotocol
```

That's the route whenever you become aware of a malicious Model Context Protocol (MCP) server, such as one that hides instructions meant to make Claude perform unintended actions. If you already added the server to Claude as a custom connector, you can also revoke the permissions you granted it at any time, by disconnecting the connector in Claude's settings or through the third-party service's security settings.